**My team is putting computer use into our product. Surely it's fine to let the agent click through cookie banners and terms of service by itself?**

Anthropic's guidance points the other way. The README of the Anthropic Computer Use Demo in anthropics/claude-quickstarts suggests asking a human to confirm any task that requires affirmative consent, and it names accepting cookies, executing financial transactions and agreeing to terms of service as examples. The same suggestion covers decisions that may result in meaningful real-world consequences.

Since you are shipping a product, a second request applies. The README asks developers to inform end users of the relevant risks and to obtain their consent before enabling computer use, which it describes as a beta feature, in their own products.